**The pages my agent visits are enormous. How do I keep page reads small?**

Scope them. In the Claude API's browser use tool (`browser_toolset_20260801`), `read_page` returns a focused subtree when the call includes `filter: "interactive"` or the `ref` (element reference) of a container:

```json
{"filter": "interactive"}
{"ref": "ref_2"}
```

Reading the accessibility tree before taking a screenshot also helps. For a typical page, a tree read often costs fewer input tokens than a screenshot, and it hands Claude references it can act on immediately.

Screenshots still have a place. When the task depends on visual layout, images, or rendering state, such as checking whether a chart actually drew, `screenshot` is the right observation.